**How to send a first message with the Anthropic SDK for AWS Bedrock on Node.js**

These steps produce a short JavaScript program that calls Claude via AWS Bedrock. The same library works in TypeScript projects, provided the compiler is version 4.5 or later.

1. Add the library to the project by running `npm install @anthropic-ai/bedrock-sdk`.

2. Make AWS credentials available before starting the program. The code below builds its client without arguments, so it expects credentials that the AWS Node SDK can recognise. The usual choices are setting `AWS_ACCESS_KEY_ID` and `AWS_SECRET_ACCESS_KEY` in the environment or keeping a shared `~/.aws/credentials` file.

3. Import the client class, `AnthropicBedrock`, create an instance, and call `client.messages.create`:

```js
import { AnthropicBedrock } from '@anthropic-ai/bedrock-sdk';

const client = new AnthropicBedrock();

async function main() {
  const message = await client.messages.create({
    model: 'global.anthropic.claude-sonnet-5-6',
    messages: [
      {
        role: 'user',
        content: 'Hello!',
      },
    ],
    max_tokens: 1024,
  });
  console.log(message);
}

main();
```

4. Run the file and read the logged `message`.

Three fields make up the request. The `model` field holds the model identifier, here `global.anthropic.claude-sonnet-5-6`. The `messages` array holds the conversation, which in this case is a single entry with the role `user` and the content `Hello!`. The `max_tokens` field is set to 1024. Because the call is awaited, it sits inside the async function `main`.